**I run /ship a dozen times a week in VS Code and approve the commit-and-push card each time. Can Claude Code remember my answer, and can I reverse that later?**

Yes to both. The card that `/ship` shows before it commits and pushes can include a third option in VS Code: **Allow, and don't ask again**. It requires Claude Code v2.1.347 or later. When you pick it, `/ship` carries on as it does with **Allow**: it commits, pushes, and opens the pull request, and then Claude reviews the change. It also saves a `Ship` allow rule for that repository in your user settings.

To be asked again, open `/permissions` and remove the `Ship` rule.